How a right appears in a cease-and-desist letter depends on its status: a registration is cited by its number, while a common-law right is supported by a paragraph of first-use evidence. To sort this out, Claude puts one batch of questions to the user. Is it a trademark registered at the USPTO, EUIPO, UKIPO or a national office, in which classes, or common-law-only with a first-use date and geographic scope? Is it a copyright, registered or not? Is it both? This opens `/ip-legal:cease-desist --send` as Step 1, in the ip-legal plugin of Anthropic's claude-for-legal repository.